An IT administrator at a small financial newsletter is writing an internal guide to the add-ons that staff use with Claude. For each one he records what it can call and whether it can change anything. When he reaches Franklin Templeton Funds and Insights, a connector listed in the Claude marketplace, the entry is short, because it works through only two tools:

```
get_ft_query_funds
get_ft_search_insights
```

The marketplace listing describes both as read-only, meaning that they retrieve information and do not modify it. Between them, the two tools give access to public Franklin Templeton fund information, fund document links and published investment insights. In his guide, the administrator can write down the two names exactly, `get_ft_query_funds` and `get_ft_search_insights`, mark each as read-only, and note that the listing names no other tools.